**Q: I'm writing an iPhone app that signs in to Zoom. Which APIs do I use in Swift to create and keep the PKCE values?**

The iOS example in the Zoom plugin's PKCE guide (Anthropic's knowledge-work-plugins repository) uses three. It fills a 32-byte buffer with random bytes through `SecRandomCopyBytes` and encodes them as the verifier, the app's secret. It computes the challenge with CryptoKit's `SHA256.hash(data:)` over the verifier's UTF-8 data. Finally, it saves the verifier in the Keychain with `KeychainWrapper`. These are the key lines, with the URL-safe base64 encoding steps for both values omitted:

```swift
import CryptoKit

var buffer = [UInt8](repeating: 0, count: 32)
_ = SecRandomCopyBytes(kSecRandomDefault, buffer.count, &buffer)

let data = verifier.data(using: .utf8)!
let hash = SHA256.hash(data: data)

KeychainWrapper.standard.set(verifier, forKey: "pkce_verifier")
```